Twice a day, the maintainer of a board-game rules explainer edits two string constants in the code: once to point at the practice environment, once to point back. Last Thursday the wrong pair got committed.

With Claude Models on Google Cloud (Anthropic managed), those two values can leave the code. They are the Google Cloud project ID and the ID of the workspace, the container that the request's resources belong to. Both the SDK client (`AnthropicGoogleCloud`, in beta) and the `ant` command-line tool pick them up from environment variables:

```bash
export ANTHROPIC_GOOGLE_CLOUD_PROJECT="my-project-id"
export ANTHROPIC_GOOGLE_CLOUD_WORKSPACE_ID="wrkspc_01AbCdEf23GhIj"
```

The maintainer replaces the sample values with real ones and exports a different pair in each environment. For `ant`, the CLI should be on its latest version, because a version that lacks support for this offering ignores `ANTHROPIC_GOOGLE_CLOUD_*` variables.